**Two workers, one Claude conversation, one fallback position**

A queue may hand each turn of a conversation to a different worker process. Worker B knows nothing of the model handover that happened on worker A, since the record is kept only in A's memory. The way across is to store the position of the entry that took over and set it on a new object in B. Watch the length of B's fallback list, because the value is positional and using it with a shorter list raises an error. This value is the index of `BetaFallbackState`, part of the beta client-side refusal fallback middleware in the Claude SDKs.